**Moving a reasoning agent from one cloud to another**

A team that relocates its tool-calling Claude agent from Microsoft Foundry to Google Cloud keeps access to reasoning inside the tool loop. Both Google Cloud offerings of Claude Models, Anthropic managed and Google managed, carry it as stable. So do Claude Platform on AWS, Amazon Bedrock with its bedrock-runtime variant, and the Claude API itself. The capability is called thinking with tool use. It qualifies for zero data retention, abbreviated ZDR, although Covered Models are subject to restrictions.